Cloud Shell is open in the Azure portal, and the developer of a bakery's wholesale-order parser on Claude wants a single command that makes the bakery's own encryption key correctly.

For customer-managed encryption keys (CMEK) with Azure Key Vault, switch Cloud Shell to Bash and run this in a Premium vault:

```bash
az keyvault key create \
  --vault-name <your-vault-name> \
  --name <your-key-name> \
  --kty oct-HSM --size 256 \
  --ops wrapKey unwrapKey \
  --tags anthropic-org-<ORGANIZATION_UUID>=true
```

It creates a 256-bit AES key, limits it to wrapping and unwrapping, and adds the organization tag. The key name must be unused in the vault, and `<ORGANIZATION_UUID>` is the lowercase Anthropic organization ID without `org_`. An RSA key changes only two flags: `--kty RSA-HSM --size 3072` in a Premium vault, or `--kty RSA --size 3072` in any vault.